**I'd love to help run an MCP group someday. What do I personally need before I can lead one?**

SEP-2149, the Model Context Protocol group governance proposal (created 2025-01-15, Final), sets four personal requirements for every Working Group Lead and Interest Group Facilitator. You must hold at least Member status on the MCP Contributor Ladder, the org-wide set of contributor roles. You need to have shown sustained engagement with the group's scope area. You have to be able to facilitate across organizational boundaries, and you must commit to running the group's operations. Beyond these, the group and its leadership need maintainer sponsorship, and Working Group Leads commit 2-3 hours a week. This describes the accepted design, since the SEP isn't updated with later changes.